When a new entity is onboarded through the TRES Finance plugin for Claude Code, the detailed work of each stage lives in a dedicated sub-skill rather than in one large skill. Claude is instructed to call each sub-skill by name, open its SKILL.md and do what it says, while managing the transitions and keeping the user aware of where things stand. The skill that plays this conductor role across 8 steps, without low-level logic of its own, is tres-onboarding.